**Q: What breaks if someone disables the Cloud KMS key for our Enterprise Frontier Safeguards bucket, or revokes Cloud Storage's permission on it?**

The bucket's objects become unreadable. In customer-owned storage on Google Cloud, part of Enterprise Frontier Safeguards (beta), the Terraform file from the Claude Console creates a Cloud KMS key that encrypts the bucket. Each of these actions makes the objects unreadable:

- disabling or destroying the key
- disabling or destroying the key's versions
- removing the key's grant to Cloud Storage

Pointing the bucket at a different key is ruled out as well: don't change the bucket's default key. Changes to what the file created can lose data or end Anthropic's access to the bucket.